**A refused file whose text may still be sent**

Rejecting an upload through Inference hooks (Claude Enterprise only) doesn't guarantee that its text stays out of the message: an app that reads the text itself and sends it with the message might not be stopped. The rejection does ensure that the file isn't stored by Anthropic and that this copy isn't passed to Claude. The member might also miss the explanation given in `deny_reason`. This is the effect of an AI security server returning `{"action": "deny"}` for a file frame, the request sent for a file check; `{"action": "allow"}` lets the file through.